Devin, a backend developer, has worked through the four topic sections of the Claude Academy course "AI Capabilities and Limitations": Next Token Prediction, Knowledge, Working Memory and Steerability. He took notes on each one separately and now has four disconnected lists. He had planned to stop there and draw the connections on a whiteboard by himself.

The course has not ended yet. Its final section is called "Putting it all together and next steps", and it includes two lessons, "When Properties Collide" and "Next Steps". They come after "Try It Out: Steerability", in that order.

To finish, Devin returns to the course on Claude Academy, opens "When Properties Collide", and continues to "Next Steps". The Course Quiz and the completion badge follow those two lessons in the course outline.